The **Expected audience** becomes visible on a Linked billing (beta) app's **Client authentication** tab once the developer clicks **Save** in the Claude Console. Client assertions, the JWTs that the identity provider issues so the back end can prove itself to `auth.claude.com`, must carry exactly that value in `aud`. They should also be short-lived and stay within the issuer's maximum lifetime, which defaults to 1 hour, because whoever intercepts one can use it until it expires.